**Which tool, which arguments, which request? Reading a Claude tool call in Python**

Executing a tool for Claude requires three pieces of information, and the Anthropic Python SDK puts all of them on one object. The tool to run, for example `create_calendar_event`, comes from `.name`. The arguments come from `.input`; once passed to your function as `tool_input`, the event title is `tool_input["title"]`. The identifier that links your answer to the request comes from `.id` and is copied into the `tool_use_id` field of the `tool_result`. The object carrying these attributes is the `tool_use` content block in `response.content`.